A learner on Claude Academy who wants a course about AI in creative work that finishes with a completion badge will find one under the title "AI Fluency for creative work". The badge is the last item in its outline. Directly before it comes a single quiz with a listed time of 6 minutes. That quiz is shown as "Quiz 1 of 1", which means no other quiz appears among the course's lessons.